When an earnings preview states something like "Management guided comp sales +3-4%", the reader needs the words that support it. The report template of the earnings-preview-beta skill (S&P Global plugin, anthropics/financial-services repository) uses that statement as its example and asks for three things: the excerpt itself in quotation marks, the earnings call transcript for the quarter with its identifier written as `(key_dev_id: [ID])`, and who said it, by name and title. Entries of this kind sit in the appendix group called Transcript Claims.